If an admin of just one organization can't change anything in Anthropic's Verification Portal, linking may be the cause: after organizations are linked, portal changes require a person with admin status in every one of them. Reversing the connection isn't an option, for a created organization or an existing one. Both behaviors come with the link between a customer-traffic organization and an internal (staff-use) organization in the Enterprise Frontier Safeguards (EFS) beta for Claude.